Keeping source-analysis wording the same for Below, At and Above students means never re-typing it. Each task N is instead inserted with `{"type": "from_shared", "key": "tN", "label": "N"}` and then a workspace block, and answer boxes are left out since writing space appears automatically. Only the Below worksheet may place a scaffold ("For Task N — ...") right above a task, one block at most, following the R4/R7 fade. Extras for a single tier, like the Above "Go further" extension, stand under separate headings. Anthropic's `k12-lesson-differentiation` skill sets these rules for its social studies worksheets.